**Strange one: I added a single external server to `networkPolicy.egress.mcpServers`, and the MCP servers in the tunnel's own namespace stopped working. Aren't those always allowed?**

They're allowed by default only while the list is empty. In the Helm chart for the Claude Enterprise MCP tunnel stack, with the egress policy turned on by `networkPolicy.egress.enabled: true`, an empty `networkPolicy.egress.mcpServers` list lets the tunnel pods reach every pod in the release's namespace. Your first entry ended that default.

From that point on, the list has to be complete. Add an entry for each MCP server that you route to, and count the servers in the release's namespace among them. Then apply the change.